Pacific Community Ventures (PCV), a mission-driven community lender, mostly serves owners of small businesses that lack the HR teams larger companies rely on to hear their people. According to Anthropic's customer case study, PCV takes the responses workers give through its surveys, strips out the names, and packages them into feedback loops around retention and satisfaction. Owners can then act on what their workers said.